**Which beta value goes with `fallbacks`?**

*My code lists fallback models under `server-side-fallback-2026-06-01`. I want to switch to `fallbacks: "default"`. Can I keep the same beta string?*

No, that switch needs the newer one. The Claude API's server-side `fallbacks` parameter, which re-runs a refused request on another model, comes in two forms. The array form, such as `fallbacks: [{ model: "claude-opus-4-8" }]`, accepts either `server-side-fallback-2026-06-01` or `server-side-fallback-2026-07-01`. The scalar form, `fallbacks: "default"`, needs `server-side-fallback-2026-07-01`. Any other `server-side-fallback-*` value returns a 400. The July value therefore covers both forms. In the TypeScript SDK, with `client` as your `Anthropic` instance:

```typescript
const response = await client.beta.messages.create({
  model: "claude-fable-5-2",
  max_tokens: 16000,
  betas: ["server-side-fallback-2026-07-01"],
  fallbacks: "default",
  messages: [{ role: "user", content: "..." }],
});
```